"placeholder rate — not confirmed" is the label placed on every affected line and on the cost sheet when a job is priced on a plant's provisional figure. Pricing proceeds, and the item stays named on the gaps list until the real value comes in, at which point the rate turns confirmed or set in environment and leaves that list. Because the figure is not the plant's actual number, it is not sensitive and may appear in the readable config, gaps list and setup summary. Claude for Manufacturing calls this a placeholder, recorded at onboarding with its assumption.